8am MyCase, the Claude marketplace plugin for 8am's legal practice management software MyCase, reaches billing records, client communications and leads as well as case files. Attorneys and staff can ask Claude to review time entries, invoices and trust balances, to read messages from the MyCase client portal, and to review leads. Payments are an exception to what Claude can handle: they can't be recorded or moved through Claude and have to be dealt with in MyCase.